An administrator at a law firm is creating the desktop app registration at the firm's identity provider and reaches the field that asks where to send users after login. He isn't sure what to enter or how the login will open.

For Workforce Identity sign-in in Claude Desktop on 3P with Google Cloud's Agent Platform (formerly Vertex AI), where users sign in with their corporate identity, the key `inferenceVertexWorkforceAuthFlow` (since version 1.25927.0) chooses how that sign-in runs. It takes `browser`, the system browser and the default, or `broker`, the OS Microsoft Entra broker.

With `browser`, he registers this redirect URI with the identity provider:

```
http://127.0.0.1:<port>/callback
```

For Microsoft Entra ID, the URI omits the port: `http://127.0.0.1/callback`. The `broker` option requires Entra ID and does not work on Linux.